**Setup window: empty lists (Claude Desktop v2.2553.0)**

The Setup window for third-party (3P) deployments of Claude Desktop gained the ability to author an empty list in v2.2553.0 (2026-09-17). It can do so for two keys, `allowedPluginMcpServers` and `allowedWorkspaceFolders`. For `allowedPluginMcpServers`, an empty list means that no plugin MCP servers are allowed beyond `managedMcpServers` and organization plugins.